`write_field_info(pdf_path: str, output_path: str)` is the Python function defined in `pdf/extract_fields.py`, a script in Anthropic's example Agent Skill for PDF forms on Claude Platform. It opens the PDF with pypdf's `PdfReader`, gets the form fields, and writes them as JSON through `json.dump`. If the script is started with the wrong number of arguments (`len(sys.argv) != 3`), it prints a usage line naming `<pdf_path> <output_json_path>` and stops with `sys.exit(1)`.

```python
from pypdf import PdfReader

def write_field_info(pdf_path: str, output_path: str):
    """Extract form fields from PDF and store as JSON."""
    reader = PdfReader(pdf_path)
    fields = get_fields(reader)
    with open(output_path, "w") as f:
        json.dump(fields, f)
# ... omitted ...
```